**New to Claude Managed Agents. What does creating an agent look like in TypeScript, and where do the model and system prompt go?**

They go on the agent object, which is the persisted, versioned definition that sessions later reference by ID. Call `client.beta.agents.create()` with a name, model, system prompt and tools:

```ts
const agent = await client.beta.agents.create({
  name: "Coding Assistant",
  model: "claude-opus-5-6",
  system: "You are a helpful coding agent.",
  tools: [
    {
      type: "agent_toolset_20260401",
      default_config: { permission_policy: { type: "auto" } },
      configs: [
        { name: "web_fetch", enabled: false },
        { name: "web_search", enabled: false },
      ],
    },
  ],
});
```

Here `model` selects `claude-opus-5-6`, `system` holds the system prompt, and `tools` lists an `agent_toolset_20260401` entry with the two web tools disabled. Keep `agent.id`, because you pass it when you start a session.